The Sentry triage quickstart for Claude Managed Agents was tested against Sentry's own organization, and its README reports HTTP 403 on all calls after a successful OAuth consent. The exact response depends on how an organization is configured. For that reason the README advises treating any SSO-enforced or policy-restricted organization as potentially affected until a manual run proves otherwise.